When a bill shows payment details that don't match what the business holds for that vendor, the next step is a phone call by the owner to the number already on file. Claude flags the changed remit-to details for that check and is told never to rewrite the vendor record from the bill. The plugin's shared file `untrusted-content.md` is cited for the rule, which appears in ap-processor, the accounts-payable skill of Anthropic's Small Business plugin.